**Do you have to call the work endpoints yourself?**

A developer who runs sessions in a self-hosted sandbox environment on the Claude API does not have to write requests for handling work items, the units of work queued for that environment. The SDKs and the CLI include a ready-made component that orchestrates those sessions and sends the requests on its own: the pre-built environment worker. The calls it makes go to the beta environment work endpoints, including Acknowledge Work (`POST /v1/environments/{environment_id}/work/{work_id}/ack`).